Diego, a network architect, is drawing a traffic map for his company's developer laptops. He needs to know which destinations a coding session talks to once developers log in with the company account.

His company is a Claude Desktop third-party (3P) organization that manages Claude Code from the Enterprise Admin Console. While a Claude Code terminal uses the organization's connection, meaning the provider or gateway on the console's **Connection** page, model requests and their content go from the developer's terminal to that provider or gateway. If a base URL is set for the provider, they go there instead. If the organization set an OpenTelemetry collector, the terminal also sends it telemetry, with the content that the administrator selected.

Anthropic belongs on Diego's map too. Claude Code contacts Anthropic for the sign-in, for the console settings, and for a few other things, such as its own telemetry.